**Why Claude Managed Agents for Notion?**

Eric Liu, Product Manager at Notion, pointed to three capabilities of Claude Managed Agents, Anthropic's suite of APIs for building and deploying cloud-hosted agents: it "can handle long-running sessions, manage memory, and deliver high-quality outputs over time." He said Notion integrated it to make Notion the best place for teams to work with agents and get things done. The result, in Liu's account, is that users can delegate open-ended, complex tasks without ever leaving Notion. His examples of that range ran from coding to generating slides and spreadsheets.